**I filtered telemetry destinations by one workspace and got back a destination that never names that workspace. Bug?**

Probably not. The `workspace_ids[]` filter on the Claude API's beta List Telemetry Destinations endpoint (`GET /v1/organizations/telemetry_destinations`) matches destinations that cover a workspace, and being named explicitly is only one way to be covered. A destination covers a workspace in any of three cases:

- Its `workspaces.type` is `all`.
- Its `include` list has the workspace.
- Its `exclude` list doesn't have the workspace.

The first and third cases explain your result, because neither involves the workspace ID appearing on the destination. Look at the `workspaces` object of the returned destination to see which applies. All three cases require the ID you sent to be one of your organization's workspaces.